`merge_runs.py`, a script in Anthropic's docx skill, merges adjacent runs with identical formatting in `word/document.xml` while leaving content and rendering unchanged. A run is a `<w:r>` element, and Word splits text across many of them because of revision ids and spell-check markers. As a result, a phrase visible in the document often doesn't exist as one contiguous string in the XML. The script accepts an unpacked directory or a `.docx` file:

```bash
python scripts/merge_runs.py unpacked/
python scripts/merge_runs.py doc.docx -o merged.docx
```